**So my export tool sometimes finishes in seconds and sometimes runs way longer, and it's invoked through programmatic tool calling. How long do I have to answer, and what do I send if it isn't done?**

The code Claude wrote waits about 4 minutes for the tool result. On the Messages API such a call can't be async, so it always gets exactly one final result, never one with `status: "running"`.

For a quick export that ends within the window, send the final result when the work is done. For a longer one, still send one final result within those roughly 4 minutes, and say in it that the export is continuing. Claude can then get the output from a later tool call, for example a call to a tool of yours that reports the export's status.